A helper function in a library's reading-recommendation service adds `anthropic.` to the model name whenever the deployment target has anything to do with Amazon. The rule seemed tidy until the team added Claude Platform on AWS as a target.

For Claude Opus 4.8, only the two Amazon Bedrock routes carry a prefix, and their prefixes differ. A fixed lookup is safer than a guess:

| Platform | Model ID |
| :-- | :-- |
| Amazon Bedrock | `anthropic.claude-opus-4-8` |
| Amazon Bedrock (bedrock-runtime) | `global.anthropic.claude-opus-4-8` |
| Claude Platform on AWS | `claude-opus-4-8` |

The unprefixed `claude-opus-4-8` is also correct on the Claude API, on Microsoft Foundry, and on Claude Models on Google Cloud in both its Google managed and Anthropic managed forms. The old helper built the wrong ID for Claude Platform on AWS and left out `global.` for bedrock-runtime.